`claude mcp list` checks the MCP servers set up in Claude Code by trying to connect to every one and printing a status for each:

- `✔ Connected` means the server started and is ready to use.
- `✘ Failed to connect` means the server didn't start.
- `⏸ Pending approval` means a project-scope server hasn't been approved yet.

Within a running Claude Code session, the `/mcp` command gives a similar check, placing ✔ beside a connected server and ✘ beside one that failed to connect.

```bash
claude mcp list
```